**Fetching a plugin from GitLab, Azure DevOps, or AWS CodeCommit**

A Claude Code marketplace entry can point at a git repository by giving its complete address. Azure DevOps and AWS CodeCommit addresses need no editing, since the trailing `.git` may be left off. Valid addresses begin with `git@`, `file://`, `http://`, or `https://`; a short `owner/repo` value doesn't work here. The plugin source type for this is `url`:

```json
"source": { "source": "url", "url": "https://gitlab.example.com/your-group/formatter.git", "ref": "main" }
```